**Can only the risky batch items use fallbacks?**

*Maybe a dozen prompts in my Claude API batch are likely to be refused. I figured I'd add `fallbacks` to just those, and at worst they error out while the rest go through. Reasonable?*

The worst case is larger than that. Batch requests don't support `fallbacks`, the field for server-side fallback (beta), and the rejection covers the entire batch. A single request carrying the field is enough to trigger a 400 `invalid_request_error`, which takes your ordinary prompts down along with the risky ones.

Submit the batch with `fallbacks` removed from every request, including that dozen. Afterward, find the requests that were refused and retry them as a separate step.